Scanned scores at a sheet-music publisher are indexed with Claude Sonnet 4.6. The lead engineer has finished the changes every starting model needs for Claude Sonnet 5.6 and asks what is left for this one.

These steps are added when starting from Claude Sonnet 4.6:

- Swap thinking budgets for an effort level.
- Swap forced tool use for `auto` and strict tools.
- Drop sampling parameters such as `temperature`.
- Replace any advisor that Claude Sonnet 5.6 rejects, and expect encrypted advice.
- Hold batch requests to 128,000 output tokens.
- Replay stored conversations through the account that produced them.
- Replace regional endpoints if calls go through Claude Models on Google Cloud (Google managed).
- Budget for more text and image tokens, and update code that rescales image coordinates.
- With a Priority Tier commitment, plan capacity without Priority Tier.

Thinking budgets, sampling parameters, and forced tool use return errors on Claude Sonnet 5.6.